`workdir` is the Python argument that sets the working directory of `EnvironmentWorker`, the SDK worker for self-hosted sandboxes in Claude Managed Agents (beta). The call below sets it to `/workspace`, which must already exist when the worker starts. In this code, `client` is an `AsyncAnthropic` client and `get_order_status` is a custom tool implemented in your code.

```python
await EnvironmentWorker(
    client,
    environment_id=environment_id,
    environment_key=environment_key,
    workdir="/workspace",
    tools=lambda env: [*beta_agent_toolset_20260401(env), get_order_status],
).run()
```